**Renaming a tool that begins with a reserved prefix**

Years ago, a pest-control company labeled its in-house lookups by species, so its dispatch agent has a custom tool called `ant__treatment_plan`. The team is preparing to upgrade self-hosted Claude Managed Agents from 0.17.0 to 0.20.0 and wonders whether such names still work.

They don't. Releases after 0.17.0 stopped allowing custom tool names that start with `ant__`, and an agent that has such a tool can't start sessions. The fix has three parts:

1. Create a new agent version in which the tool has another name, such as `treatment_plan_ants`.
2. Point coordinators (agents that direct subagents) and clients to that version.
3. Have clients handle both the old and the new name until existing sessions end.

The same work applies when upgrading from any release older than 0.17.0.